**Keeping postmortem inputs and outputs together**

Files such as `postmortem-template.md`, `checkout-service-logs.txt`, and `error-rate-graph.png` are typical inputs for an incident write-up, along with the runbook. When they are gathered in one location and Claude Cowork is pointed at it, Claude takes the template from there. The finished draft, timeline, and action-item tracker end up in the same place. That location is the task's working folder.